**When a shell command hits its timeout in Claude Code, what comes back? Is the output lost?**

The output produced up to that point is shown. Claude Code 2.1.311 (October 26, 2026) improved the result for shell commands that reach their timeout. It began showing the output so far, and it says the command is still running in the background. For a slow build or a long test run, this means the result contains the partial output. Don't read the timeout as the end of the command, because the message tells you it is still running.